**Confirming that a Claude Code policy took effect**

Suppose a developer reports that your organization's Claude Code policy has no effect, or you have deployed managed settings to one machine and want proof before the fleet-wide rollout. Two questions need answers on that machine: which managed source did Claude Code pick, and what did it discard? The first is answered by `/status`, which names the selected source. For the second, run `claude doctor`, whose output lists what was dropped.